A developer debugging a spreadsheet-cleanup agent wants each logged request to show the complete history. Instead, later requests hold only the newest messages, although he never turned on anything like that.

The cause is a default. The Claude SDK's beta tool runner uses a message thread unless told otherwise. Message threads are a beta feature that keeps the conversation on the server, so later turns send only what is new. He can switch this off when creating the runner, with other arguments elided here. Python:

```python
tool_runner(..., thread=False)
```

TypeScript:

```typescript
toolRunner({ ..., thread: false })
```

If he leaves threading on, one more default applies. A tool runner that creates its own thread uses the `continue_unthreaded` setting. It therefore carries on without `thread` after a `thread_unsupported_request` error, and also when the first continue request after a replay returns `thread_not_found` again.